Claude Platform on AWS supports webhooks for Claude Managed Agents, and so does the Claude API. Webhooks are the mechanism that notifies a registered endpoint of major state changes, such as a session going idle. These two are the platforms on which the feature can be used, and it carries beta status on each, so choosing one over the other does not change its release stage.